**Q: My big refactor in Claude Code finished faster than I figured it should, and someone said "subagents." What are those, and did I enable them by accident?**

You probably didn't enable anything, because Claude often uses them on its own. Subagents are specialized agents that Claude Code can spin up for large jobs, such as multi-file refactors and broad codebase searches. They work in parallel, which is why some tasks finish sooner than you'd estimate, and they do so without cluttering your main conversation.

You aren't limited to the ones Claude starts by itself. If you have a workflow that you repeat, you can also define your own custom subagents for it.